**Exposing added directories and configuring multi-line input in Claude Code**

External scripts that read Claude Code's statusline JSON can find out which directories a user added through `/add-dir`. Since version 2.1.47, that information sits in the `workspace` section under the name `added_dirs`. For users who want to configure how multi-line input is entered, the same version introduced a keybinding action, and its name is `chat:newline`.